A purchasing clerk knows only the brand name of the software she logs into each morning, and that name could mean several products. She offers the web address of the sign-in page and suggests Claude work out the rest from there.

The `custom-connector` skill in the Claude for Manufacturing plugin forbids that shortcut. Where a system's name is ambiguous, it tells Claude to ask the system's administrator for product, version and hosting, and never to infer them from a login URL. The clerk's useful move is to get those three answers from whoever administers the system. The skill attaches a further caution. Version and hosting narrow the search, but they do not by themselves prove that any rung of its access ladder works. That ladder, seven ranked ways of reaching a system, still has to be worked in order.